A startup founder watches spending closely. Before continuing an old Claude Code conversation, he wants to know whether it is probably still cached and what caching it again would cost.

In Claude Code v2.1.251 or later, a `SessionStart` hook (a handler run when a session starts or resumes) receives both answers, provided `source` is `"resume"` or `"fork"` and the transcript contains at least one response from Claude.

```json
{
  "context_tokens": 182340,
  "prompt_cache_likely_expired": true,
  "estimated_cache_write_usd": 1.1396
}
```

`prompt_cache_likely_expired` is `true` when the last response is older than the session's prompt cache lifetime, or when a later compaction replaced the cached conversation. `estimated_cache_write_usd` estimates, in US dollars, the cost of writing `context_tokens` (the tokens that the first request re-sends as its prompt) to the prompt cache on the session's model. The estimate excludes the response.